**A pause helper that doesn't satisfy the API**

A drone survey service has Claude request map stitching, which reports "running" first and finishes later. The developer already wrote a small delay function and exposed it as a tool called `wait`, yet the Claude Messages API returns a 400:

```text
a request with a running or late result needs an entry for the wait tool
```

The error appears when `messages` contain a running result (`status: "running"`) or a late result (one that follows an earlier result of the same call) and `tools` has no entry for the wait tool of async tools. A custom tool named `wait` doesn't count as that entry. The order of the fix matters: first rename the custom tool and its earlier calls in `messages`, then declare the wait tool in `tools`.